A WARNING badge with a tooltip on one version in a hillclimb `report.html` is produced by attaching a note to that version:

```json
{ "id": "v4", "suspicious": { "note": "Scores jumped sharply; check the grader." } }
```

A different marker, the "mixed" chip, appears when the version's rows have two or more distinct `row.model` values. In the hillclimb/v2 `state.json` schema, the badge traces to `suspicious`, typed `{ note: string }`, and the chip traces to `model`, typed `string | string[]`. Both are fields of the `Variant` object.